A junior lawyer at an online travel agency hears about a new AI regulation at a conference. His team's weekly AI policy check found no gaps, and he asks whether that result takes the new rule into account.

It does not. The weekly check comes from the policy-monitor skill in the AI Governance plugin (`ai-governance-legal`, in the anthropics/claude-for-legal repository), and that skill monitors internal practice drift, not external legal changes. Drift here means the AI policy falling behind what the organization has approved in its own AI impact assessments, triage results and vendor AI reviews. A sweep with no gaps speaks only to how the policy compares with those saved outputs. Catching incoming regulations is the job of a different skill, `reg-gap-analysis`, and that is where the lawyer should take his question.